**A shortcut in a federation rule that admits every pod**

Someone setting up Claude API access for one reporting job may be tempted to avoid typing the job's exact Kubernetes identity. Writing `system:serviceaccount:*` lets the exchange match, but it also covers all service accounts in all namespaces, so every pod in the cluster can get a federated Anthropic token. Naming both parts closes that gap: for a service account `exporter` in namespace `reports`, use `system:serviceaccount:reports:exporter` and add no trailing `*`. The field in question is `subject_prefix`, in the Workload Identity Federation rule.